**Claude Code v2.1.348 and `*.localhost` token endpoints**

Claude Code v2.1.348 marks the change in how an MCP OAuth token endpoint at `*.localhost` is treated. Before that version, Claude Code refused to send a token request to an `http://` endpoint at such an address. On the v2 runtime, `*.localhost` is now among the addresses exempt from the HTTPS requirement, together with `localhost`, `127.0.0.1`, and `::1`.